# Prompt caching and billing under threshold compaction

Threshold compaction is a beta feature of the Claude Messages API, enabled with the `compact-2026-01-12` header and a `compact_20260112` edit. Once input tokens reach a trigger, the API summarizes older context and returns the summary in a `compaction` block. That summary affects both the prompt cache and the bill.

The summary is text the cache has never held, so it has to be written as a fresh entry. If the request has no additional cache breakpoints, that change also invalidates a cached system prompt, and the prompt gets re-cached together with the summary. The remedy is a `cache_control` breakpoint at the end of the system prompt. The prompt is then cached apart from the conversation: after a compaction it is still read from cache, and only the summary is newly written. A long system prompt stays cached this way across many compaction events.

The summary can carry its own breakpoint when it is passed back in an assistant message:

```json
{
  "role": "assistant",
  "content": [
    {
      "type": "compaction",
      "content": "[summary text]",
      "cache_control": { "type": "ephemeral" }
    },
    {
      "type": "text",
      "text": "Based on our conversation..."
    }
  ]
}
```

Producing a summary takes an extra sampling step, and that step counts toward rate limits and billing. It appears in the response's `usage.iterations` array as a `compaction` entry, followed by the main `message` entry, each with its own `input_tokens` and `output_tokens`. Sending an earlier `compaction` block back on later requests adds no compaction cost. Those responses still include `usage.iterations`, as every response does with the compaction beta enabled, but a `compaction` entry shows up only when a new compaction was triggered during that request.